A product manager at an education company asks her developers to name the correct way to cut course materials into pieces for a tutoring tool built on the Claude API. She gets three confident, conflicting answers and wants to know who is right.

There is no single best chunking strategy for a RAG (Retrieval Augmented Generation) pipeline, where chunking means splitting documents into pieces that get inserted into prompts. The right approach depends on the specific documents, the use case, and the trade-off accepted between implementation complexity and chunk quality. She can settle the debate on those terms. Guaranteed formatting favors structure-based chunking, which splits on headers and sections. Mixed content favors size-based chunking, which cuts equal lengths and works with anything. Semantic-based chunking, which groups related sentences, produces the most relevant chunks but is computationally expensive and more complex to implement.